**Q: So with the Microsoft Docs plugin installed, I can simply ask Claude to look up a Microsoft topic and it searches the docs itself? That's how I understood it, but I wanted to be sure.**

Your understanding matches the plugin's marketplace listing. You ask Claude to look up any Microsoft technology topic and, according to the listing, Claude automatically searches the official docs. There is a second way to use the Microsoft Docs plugin as well: when you need a complete tutorial or a detailed API reference, you can ask Claude to fetch the full documentation page. The plugin's fetching tool converts that page to markdown.